An engineering manager, Helen, is choosing tools to keep her team's Jupyter notebooks in good shape. She asks what Anthropic uses to check the example notebooks that it publishes for Claude developers.

The Claude Cookbooks repository (anthropics/claude-cookbooks) uses automated tools to maintain code quality, and its CONTRIBUTING.md calls the set "The Notebook Validation Stack." It has three parts:

- nbconvert handles notebook execution for testing.
- ruff is a fast Python linter and formatter with native Jupyter support.
- Claude AI Review is code review using Claude.

Each part covers a different kind of check: nbconvert runs the notebook, ruff lints and formats its code, and Claude reviews it. Helen can map those three roles of execution, linting with formatting, and review against what her team already has.